A pull request at a coworking-space chain promises simpler access to the room-booking agent on a self-hosted Claude Managed Agents server. It adds the member portal's client ID to one field and `default_role: user` to another. The reviewer knows the portal forwards its tokens to a door-lock vendor and that day visitors get logins too.

Both edits to the `auth.issuers` entry widen access. `audiences` holds the values that a token's `aud` claim can carry. With an application's client ID listed, the server accepts that application's tokens from anyone who holds one. List it only if those tokens go nowhere else, which rules out this portal.

`default_role` is the role of any caller whose groups match no `roles` entry. Set it only if everyone who can get a token for that audience should have access. Here, `roles` entries for the member groups fit better.